# Annotated script: submit a cached batch, then call it off

This Python SDK script creates a small batch with the Message Batches API, which runs Claude requests asynchronously, and then cancels it. It is a way to see both calls side by side.

```python
import anthropic
from anthropic.types.message_create_params import MessageCreateParamsNonStreaming
from anthropic.types.messages.batch_create_params import Request

client = anthropic.Anthropic()

def build(custom_id, question):
    return Request(
        custom_id=custom_id,
        params=MessageCreateParamsNonStreaming(
            model="claude-opus-5-6",
            max_tokens=1024,
            system=[
                {"type": "text", "text": "You answer questions about game rules.\n"},
                {
                    "type": "text",
                    "text": "<the full rulebook>",
                    "cache_control": {"type": "ephemeral"},
                },
            ],
            messages=[{"role": "user", "content": question}],
        ),
    )

batch = client.messages.batches.create(
    requests=[
        build("scoring", "How is scoring done?"),
        build("turn-order", "Who moves first?"),
    ]
)

message_batch = client.messages.batches.cancel(batch.id)
print(message_batch)
```

**The `build` function.** It gives every `Request` the same `system` blocks. The rulebook block carries `"cache_control": {"type": "ephemeral"}`, which marks the long document for prompt caching. Cache hits in batches are best-effort.

**The `cancel` call.** It applies to a batch that is currently processing. Right afterward, `processing_status` is `canceling`, and it turns to `ended` when cancellation is finalized.

**The printed object.** In Anthropic's example of a cancel response, the `"type"` is `"message_batch"`, `cancel_initiated_at` holds a timestamp, and `results_url` and `ended_at` are `null`. Its `request_counts` shows `processing` at 2 and `canceled` at 0.

**What the script leaves out.** It never waits. To learn when cancellation is final, poll `client.messages.batches.retrieve(batch.id)` until `processing_status` is `ended`, just as for normal completion. The ended batch is not necessarily empty, since it might contain partial results for requests processed before the cancellation.